A Java engineer on a port's container-scheduling dashboard has started writing a network interceptor. Its only job is to attach an extra header to outgoing Claude requests so that an experimental feature turns on.

The interceptor is unnecessary. The Claude client SDKs send the `anthropic-beta` header, which opts a request into betas (experimental features), on the developer's behalf. In Java the call goes through `client.beta()` and each beta name is added with `.addBeta()`. The other languages follow the same two steps:

| Language | Beta namespace | Where names go |
| --- | --- | --- |
| Java | `client.beta()` | `.addBeta()` |
| Rust | `client.beta()` | `.add_beta()` |
| C#, Go | `client.Beta` | `Betas` |
| PHP | `$client->beta` | `betas` |
| Python and the rest | `client.beta` | `betas` |

The name passed in is the exact one from the feature's documentation. Betas may change with notice or be removed.